# Migration checklist: moving from Claude Sonnet 4.6 on bedrock-runtime to Claude Fable 5.2

This checklist is for a team that runs Claude Sonnet 4.6 on Amazon Bedrock (bedrock-runtime), measures each prompt with token counting before sending it, and plans to adopt Claude Fable 5.2. Token counting returns an estimate of a message's input tokens.

**1. Record how counting works today.** On bedrock-runtime, counts come from Amazon Bedrock's `CountTokens` API. That route serves four models: Claude Haiku 4.5, Claude Sonnet 4.6, Claude Opus 4.5 and Claude Opus 4.6.

**2. Check the target model against that list.** Claude Fable 5.2 is absent from it, so bedrock-runtime will not count tokens for the new model.

**3. Keep the two Bedrock names apart.** Amazon Bedrock and Amazon Bedrock (bedrock-runtime) are separate entries with different coverage. The first counts tokens for the Messages API on all models, and the second stops at the four named above.

**4. List the possible destinations.** No other platform with token counting has a short model list. The Claude API, Amazon Bedrock, Claude Platform on AWS, Microsoft Foundry, Claude Models on Google Cloud (Anthropic managed) and Claude Models on Google Cloud (Google managed) each support all models. Claude Platform on AWS and Microsoft Foundry match the Claude API's Messages API coverage.

**5. Recount the prompts.** Claude Fable 5.2 uses the tokenizer introduced with Claude Opus 4.7, which counts roughly 30 percent higher than models before Claude Opus 4.7, with the exact increase depending on the content. Counts measured on Claude Sonnet 4.6 should not be reused to estimate cost or context window fit. Count again with `"claude-fable-5-2"` as the `model`.